# Worked example: two runs of `/code-review --comment`

This example follows the instructions that the code-review plugin's `/code-review` command (from `anthropics/claude-plugins-official`) gives Claude. The `--comment` argument makes the command post to the pull request instead of only printing to the terminal.

**Run one: an issue is found.** Suppose the pull request is in `anthropics/claude-code`, and an inline comment has to link to `package.json`. One draft might try to fill in the commit with a shell command, in this style:

```
https://github.com/owner/repo/blob/$(git rev-parse HEAD)/foo/bar
```

The command warns that this will not work. The comment is rendered directly in Markdown, so the full git sha, the commit's identifier, must already be written into the link. A link that meets the requirements looks like this:

```
https://github.com/anthropics/claude-code/blob/c21d3c10bc8e898b7ac1a2d745bdc9bc4e423afe/package.json#L10-L15
```

Checking it against the command's rules gives four results:

- The sha `c21d3c10bc8e898b7ac1a2d745bdc9bc4e423afe` is written out in full.
- The repository named, `anthropics/claude-code`, is the one under review, as required.
- A `#` sign comes straight after the file name `package.json`.
- Lines 10 to 15 appear as `L10-L15`, which follows the `L[start]-L[end]` format.

**Run two: nothing is found.** With `--comment` given and no issues to report, Claude is told to leave a summary comment on the pull request. It carries the heading `## Code review`, and its text reads "No issues found. Checked for bugs and CLAUDE.md compliance." The CLAUDE.md files it mentions hold the repository's guidelines.